**I'm new to the ant CLI. A teammate said `ant apply` only deals with agent definitions and has no step where I approve anything. Is that right?**

Your teammate is mistaken on both counts. The `ant apply` command, added in version 1.30.0 of the ant CLI, covers five kinds of resources: agents, environments, skills, memory stores, and deployments. It also includes an approval step. You describe those resources in files in your repository, then run the command:

```
ant apply
```

It prints a plan, and you approve that plan. Anthropic's changelog entry of September 3, 2026 gives the sequence in that order: describe the resources in files, run `ant apply`, and approve the plan.